**Q: How does the spec get written in Anthropic's Claude Code, Level 2 workshop?**

Claude Code interviews you and turns your goal into the spec. You supply the goal for the project you want to hand off and answer its questions. The resulting spec covers the whole project and is split into pieces, and each piece has its own acceptance criteria. Later steps of the workshop build on this: Claude Code writes failing tests from the spec, and the pieces are run in parallel with subagents.